Nothing is running yet at a veterinary clinic software company, but its developer already plans for a Claude agent to look up appointment slots. She has the code for an MCP server in a repository and hopes that a setting in the Claude Console will run it for her and make it reachable.

Only the second half of that hope matches MCP tunnels on Claude Platform, a research preview feature that requires requesting access. A tunnel routes traffic to MCP servers that run in your private network, and it does not host them. One or more MCP servers running in that network are a prerequisite.

Her order of work is therefore fixed. She first deploys the appointment server inside the company's network, then creates a tunnel in the Console, and runs the tunnel stack, the components on her side, with Helm or Docker Compose.